`anthropic-version` and `anthropic-beta` are the two Anthropic headers that List Memory Versions accepts on Amazon Bedrock. List Memory Versions is the beta Claude API endpoint that returns a memory store's version history. Both headers are optional: the first is a string and the second is an array of beta values. Anthropic's example curl request sets them like this:

```bash
-H 'anthropic-version: 2026-10-21' \
-H 'anthropic-beta: managed-agents-2026-04-01'
```

In that request the version value is `2026-10-21` and the beta value is `managed-agents-2026-04-01`.